When an Anthropic employee accesses customer data under a permitted access reason, an organization can find out when it happened and which part of Anthropic the employee belongs to. Both answers sit in the compliance activity feed of the Claude API, listed with `GET /v1/compliance/activities`, on records whose type is `anthropic_access` (the `AnthropicAccess` object). The moment of access appears as a date-time string in `accessed_at`, while the employee's team or department appears in `accessor_department`. Neither value is guaranteed, because both fields are optional and nullable.